A machine learning engineer is tempted to move a chat product onto a smaller, cheaper model but fears the answers will get noticeably worse. BrainLogic's experience with Zapia, its AI assistant for Latin American consumers, bears on that fear. Zapia sent most of its traffic to Claude Haiku, described in Anthropic's case study as the smallest and fastest model in the Claude family, and the case study reports that the team was impressed by its performance. Juan Olloniego, BrainLogic's Head of Engineering, said: "The reasoning is high quality for Haiku. We didn't expect smaller models to perform so close to the larger ones." That is his team's assessment from its work on Zapia.